**Do and don't: a long-running data-analysis agent on the Claude API**

These rules suit an agent that runs many tool rounds on a Claude model with preserved thinking, where changing earlier content can invalidate thinking and produce a 400 error from the prefix check.

**Analyst comments typed mid-run**

- Do attach them to the outgoing tool-result message as a text block after the last `tool_result`, before sending it.
- Don't do so when the turn used programmatic tool calling or has a server tool call with no result yet. That message must then consist solely of `tool_result` blocks, so hold the comment for the next user message.

**One-off nudges from the application**

- Do use a turn-scoped system message, with the beta header `mid-conversation-system-clear-at-2026-08-21`:

```json
{
  "role": "system",
  "clear_at": "next_user_message",
  "content": "State the row count before you summarize the query result."
}
```

- Don't expect clearing without the header. The fallback is an ordinary system message that you leave where it is. It never clears, so such reminders accumulate.
- Don't send one after every tool result on Claude Sonnet 5.5, which can ignore it as a prompt injection.
- Do confirm that your platform and model accept mid-conversation system messages. Not all do, though on a supporting platform every model with preserved thinking qualifies. For a model that takes none, write the nudge as a text block in the user message.

**Old query output and charts**

- Do let context editing clear them. Send `context_management` with an edit of type `clear_tool_uses_20250919` and the beta header `context-management-2025-06-27`. Images inside the cleared tool results go with them.
- Don't blank out or truncate stored results in application code, since that invalidates the thinking produced after them.